A travel-itinerary app calls the Claude API in many places, and only some calls should be charged to the agencies that use it. The developer wonders whether all of them need an opt-in header, and whether the launch plan can count on the interface staying fixed.

Linked billing, which lets a customer's Claude organization pay for an app's usage, is in beta on the Claude API. Its beta header is `user-profiles-billing-2026-10-01`, and only requests that send `billing_policy` need it. Calls without `billing_policy` can go without the header.

As for stability, Claude Platform OAuth is a Beta Service, meaning prerelease software provided under the developer's agreement with Anthropic. Endpoints, parameters and behavior can change during the beta, and it might not be suitable for production use, which belongs in the launch plan's risks.